Bringing Insira's global regulatory content into Claude is the job of a connector found in the Claude marketplace on claude.com. According to the listing, that content is curated by humans and is trusted. The connector that makes this link is called the Cortellis Regulatory MCP, and its marketplace page is titled Cortellis Regulatory Intelligence.